**Q: My assumption was that organization setup for Enterprise Frontier Safeguards is recurring work, so I put it in our sprint template. We sell an app built on Claude. Was that right, and what does the setup involve?**

Take it out of the template. For a company that serves Claude to its own customers, setting up the organization for Enterprise Frontier Safeguards (EFS) is done once. It has three parts: the terms, the bucket, and the workspaces. The "Set up your organization" guide covers them.

EFS is in beta and is available under your agreement with Anthropic. If you also want it for your staff's own use of Claude, that happens in a separate internal organization, which can get EFS under the same EFS terms. Creating or linking that organization makes a link that can't be undone.